**Q: I've scrolled through the whole tool picker in the Enterprise Admin Console and can't find anything for nested sessions. Am I looking in the wrong place?**

The names aren't there. For Claude Desktop on third-party (3P), neither the Enterprise Admin Console nor the in-app configuration window shows the two nested-session tools in its tool picker. Nested sessions are the separate sessions that Claude starts for a task in Code.

To block them, add `mcp__ccd_session__start_session` and `mcp__ccd_session__hand_off_to_session` to `disabledBuiltinTools` in a JSON copy of your full configuration, then import that JSON. Take care in the console: an import replaces your configuration. Start from the current configuration and add the two names to it, so that the imported JSON still carries your other settings.